A nightly job uses an agent to reorganize a photo studio's file archive. To keep it from stalling at 3 a.m., the developer made the script say yes every time the agent paused for permission.

That shortcut should go. In Claude Managed Agents, a tool call whose event has `evaluated_permission == :ask` waits for a decision, and the developer writes the logic behind it. A function such as `approve(event)` can ask a person or apply a rule. When nobody is watching the run, the answer should be `"deny"`; never allow every paused call.

```ruby
def approve(event)
  false # unattended run: deny
end

client.beta.sessions.events.send_(
  session.id,
  events: [{
    type: "user.tool_confirmation",
    tool_use_id: event.id,
    result: approve(event) ? "allow" : "deny"
  }]
)
```

`approve` is your own Ruby code and is not part of the SDK.